Claude Mythos 5.2 reaches verified organizations through Anthropic's own Claude API and through four cloud offerings. Those four are Amazon Bedrock (bedrock-runtime), Microsoft Foundry, Claude Models on Google Cloud (Google managed), and Claude Models on Google Cloud (Anthropic managed). Google Cloud accounts for two of the five platforms, one managed by Google and one managed by Anthropic. The model remains available only to organizations verified through Anthropic's verification programs.